**If the same business rule shows up in ten different files, will the code-modernization plugin give me ten copies of it to wade through?**

It won't. Rule extraction in the code-modernization plugin for Claude Code folds the same rule found in several files into a single rule. The 1.0.0 changelog calls this proportional rule extraction, and the second half of that idea is that the number of rules follows the size of the code. A repeated rule counts once, and the overall rule count scales with how much code is being analyzed.